**My research agent has a pile of background notes. Do I have to load all of them into the prompt at the start?**

No. The Claude API memory tool is the key primitive for the opposite approach, called just-in-time context retrieval. The agent stores what it learns in memory files as it works, then pulls a piece back only when it needs it. The active context stays focused on whatever is relevant to the current step. That matters most in long-running workflows, where loading every note upfront would overwhelm the context window. The tool runs client-side, so your application has to supply the storage that holds those files and carry out the operations that Claude requests.